**A deep vulnerability scan on each pull request**

Amara maintains build automation for a small payments-tooling company. Developers are supposed to run a vulnerability scan before merging, but they forget, and she wants it to happen on the pull request itself.

The Claude Security plugin in GitHub Actions is the deep-scan layer for pull requests. Its job runs a multi-agent scan of the pull request's changes, posts a review and suggested fixes, and can block the merge.

Two warnings apply. Amara should use the job only in a repository where she trusts everyone who can push, because anyone adding text or code to the branch can steer the scan, have it run that code, and send model requests on the job's credential. In a public repository, the review, job summary, or report artifact can disclose a live vulnerability; scanning in a Claude Code session keeps findings private.